**We start tasks on an Opus model and hand them to Claude Sonnet 5.6. Surely the newest Opus is the safest choice for keeping the reasoning?**

It's the one Opus handoff here that loses it. A conversation that moves from Claude Opus 5.6 to Claude Sonnet 5.6 doesn't keep its reasoning.

Claude Sonnet 5.6 does read thinking blocks, the blocks that hold a model's reasoning, from Claude Opus 5.5 and Claude Opus 5. A conversation that starts on either of those and moves to Claude Sonnet 5.6 retains its reasoning, and so does one that starts on Claude Sonnet 5.5. Reading Claude Opus 5.5 and Claude Opus 5 blocks is an improvement over Claude Sonnet 5.5, which can't read blocks from either model.